Placement rules for tool-change messages are the same under two Claude API betas, `inline-tools-2026-09-15` and `mid-conversation-tool-changes-2026-07-01`. A tool-change message is a `role: "system"` message holding a `tool_addition` or `tool_removal` block. Defining tools by value with the newer header opens no additional positions in the history for such a message. One rule to carry over in particular: no tool change may come directly after a paused assistant turn.